Rosa, an IT trainer, is building a slide that introduces colleagues to letting Claude work with Outlook, SharePoint, OneDrive, and Teams. She wants a short "about the provider" box and has only half-remembered notes on Anthropic's certifications.

Her slide covers Claude's Microsoft 365 connector, the Anthropic-hosted integration available on Free, Pro, Max, Ultra, Team, and Enterprise plans. The box can state what Anthropic lists under its certifications for this connector:

- SOC 2 Type II, with an annual audit
- ISO 27001 certified
- DPA available on Team and Enterprise plans

The third item is the one tied to particular plans, so Rosa should keep that condition on the slide. The connector runs on all six plans, while the DPA is listed for Team and Enterprise.